**User-defined tools: one feature, two wiring styles**

User-defined tools, also called custom tools, are tools that a developer describes so that Claude can call them. Every Claude model supports them, but the setup follows the API in use. In the Messages API, the definitions go in the request's `tools` parameter, Claude calls them with `tool_use` blocks, and the application answers with `tool_result` blocks. Managed Agents works with events instead: the tool is declared on the agent with `type` `"custom"`, each call arrives as an `agent.custom_tool_use` event, and an allowed call is answered with a `user.custom_tool_result` event.